Priya runs infrastructure for a small software company, and her team already keeps its setup in Terraform. She wants her configuration to read details about one colleague who belongs to the company's Anthropic organization. The Anthropic Terraform provider, which manages an Anthropic organization and Claude Managed Agents resources as code, covers this with a data source named `anthropic_organization_user`. That data source reads information about a User in an Anthropic organization.

Her configuration must point to the provider with `source = "anthropics/anthropic"`, and `terraform init` then installs it from the Terraform Registry. This is the only official source address. A provider runs with access to her Anthropic credentials, and one installed from any other address could read them. The provider is in public beta, so breaking changes may require updates to her configuration as development continues.